**Can I treat the 1.2 million sessions in Anthropic's Claude Cowork study as a measure of total traffic?**

You can't. The sample in Anthropic's May 2026 Claude Cowork study was collected at a capped rate, meaning a fixed maximum number of sessions per hour, rather than as a fixed percentage of traffic. Every number reported is therefore a share of sampled sessions and not an absolute volume. Anthropic noted two consequences: the sampled session and organization counts do not reflect total Cowork usage or growth, and usage during busier hours of the day is somewhat underrepresented relative to usage during quieter hours.